`add_results` is an application helper in this Python loop for async tools on the Claude Messages API. If no Claude response was stored since the last `user` message of tool results, it rebuilds that message with the new results. A newer result replaces the older one with the same `tool_use_id`. Replacing is right when a final result follows a first `"running"` result. Progress updates need different handling.

```python
last_results = {}  # by tool_use id; cleared whenever a response is stored

def add_results(results):
    if last_results:
        messages.pop()
    for result in results:
        last_results[result["tool_use_id"]] = result
    messages.append({"role": "user", "content": list(last_results.values())})
```